**Ownership table: who does what in an agent built on the SDK browser toolset**

Teams adopting the browser toolset (beta, in Anthropic's Python and TypeScript SDKs) can assign duties from this table. The *driver* is the object that operates the browser. The *tool runner* is the SDK helper that can run the agentic loop.

| Duty | Owner |
|---|---|
| Running the loop | SDK |
| Configuring checks, such as a URL policy for `navigate` or an approval callback | Developer |
| Running those checks on Claude's tool calls | SDK |
| Sending a call that passes to the driver | SDK |
| Building the `tool_result` from the driver's return value | SDK |
| Supplying the browser and the driver | Developer |
| Registering the driver: `tools=[browser]` in Python, `tools: [browser]` in TypeScript | Developer |
| Closing the toolset | Developer |

The computer toolset, also in beta, splits the loop, the checks and the environment the same way, with a desktop in place of the browser.

Three rows need comment. The checks come before the driver, so a call that fails one is not sent on. The entry in `tools` is the driver instance itself. Closing is listed under the developer because the runner never closes the toolset.

Supplying a driver rarely has to mean authoring one. Implementing your own is an advanced case for when no provider's driver fits, and a browser automation library such as Playwright can be the basis. The `browser-toolset` folder of the anthropics/claude-quickstarts repository holds an example browser driver in Python and TypeScript that controls Chromium through the Chrome DevTools Protocol (CDP). That example isn't production code.